**Class is waitlisted. Can RailCore in Claude suggest something confirmed instead?**

It can. The RailCore connector for Claude checks seats and fares for a travel class on Indian Railways trains, and when that class is waitlisted it shows confirmed options of four kinds: from a nearby halt, on another day, in another class, or on another train. Timing matters for late-night searches, because seat checks pause during IRCTC's nightly maintenance, which runs from about 11:45 PM to 12:20 AM IST. RailCore only finds the options; the ticket itself is booked on IRCTC.